The prior-auth-review-skill in Anthropic's anthropics/healthcare repository lists implementation requirements for handling data during a prior authorization review. Claude is told never to overwrite waypoint files, the JSON outputs in `waypoints/`, without asking for confirmation or backing them up, and to check that they have the expected structure before proceeding. It should show progress during MCP queries and data analysis. If optional data is missing, it should continue with the available data and note the limitations.